# Pre-warm request versus real request: what differs and what must match

Pre-warming on the Claude Messages API sends a no-output request that fills the prompt cache before users arrive. It works only if the real request shares the cached prefix.

| Element | Pre-warm request | Real request |
|---|---|---|
| `max_tokens` | 0 | A normal budget, such as 1024 |
| User message | A placeholder with non-whitespace content, read but never answered | The user's question |
| System prompt or tools | Shared, with the explicit `cache_control` breakpoint | Identical |
| Thinking configuration, `output_config.effort` | Same as the real request | Production values |
| Output billing | Zero output tokens | Generated output tokens |

In Python, defining the shared block once keeps it identical:

```python
client = anthropic.Anthropic()

SHARED = [
    {
        "type": "text",
        "text": "You answer questions about our product catalog: ...",
        "cache_control": {"type": "ephemeral"},
    }
]

warm = client.messages.create(
    model="claude-opus-5-6",
    max_tokens=0,
    system=SHARED,
    messages=[{"role": "user", "content": "warmup"}],
)
```

The call returns `stop_reason` `"max_tokens"` and `content` `[]`.

The breakpoint belongs on the last shared block. Marking the placeholder instead ties the entry to that text, and the follow-up misses. Automatic caching has the same flaw here, because it selects the last block, which is the placeholder.

Thinking configuration and effort must match because they are rendered into the prompt; different values can produce an entry that production requests never hit. Extended thinking (`thinking.type: "enabled"`) cannot be combined with `max_tokens: 0` and is rejected with `invalid_request_error`.

A prefix that is not yet cached incurs the usual cache write charge, and `usage.cache_creation_input_tokens` shows whether the write occurred.